**Going past 128K tokens on Claude Sonnet 5.5**

An ordinary Claude API request to Claude Sonnet 5.5 tops out at 128K output tokens, with thinking counted in. A 200K-token result calls for batch processing with the extended output beta, which sets the ceiling at 300K. The same route works for Claude Sonnet 5 and 4.6, Claude Haiku 5.5, and Claude Opus 4.6, 4.7, 4.8, 5 and 5.5, all of which are otherwise held to 128K.